**Q: New here. What is a "Custom Connector" in Claude, and do I have to write code to use one?**

A Custom Connector is the bridge between Claude and a remote MCP server, which is a Model Context Protocol server hosted on the internet. It links Claude directly to the tools and data sources in your workflows. There are two ways to use one. You can connect Claude to an existing remote MCP server provided by a third-party developer, which you do in Claude's settings by entering the server's URL and completing any authentication. Alternatively, you can build your own remote MCP server to connect Claude with any tool. With third-party servers, connect only to those from trusted sources.